**Q: Why does the code-modernization preflight dig through our CI files before it tries compiling anything?**

Something already builds your system, and Check 3a of `modernize-preflight` treats that definition as the most honest record of the pinned toolchain, where dependencies really come from, and what a naive build skips.

Claude is told to find the CI or pipeline definition (`azure-pipelines.yml`, `Jenkinsfile`, `.github/workflows/`, `.gitlab-ci.yml`, build JCL procs, a `Makefile`) and the build configuration above or beside the code (`Directory.Build.props`, `nuget.config`, a parent POM, `settings.xml`, `.mvn/`, a private-registry `.npmrc` or `pip.conf`). It quotes the pinned version and the dependency source and flags anything bespoke, since a homegrown binary-resolution scheme is something a transformation must not discover halfway through.